# Rillet: An ERP Plugin for Claude

Rillet appears as a plugin in the Claude marketplace at claude.com/marketplace/plugins/rillet. ERP stands for enterprise resource planning, the category of software that holds a company's business and accounting records. The plugin connects Claude to a user's Rillet general ledger, the central record of a company's accounting entries, so that Claude can search, analyze and act on the user's Rillet ERP data.

## What the connection is for

The marketplace listing names four kinds of work that a user can do in plain English once Claude is connected:

1. Querying financials.
2. Analyzing revenue and SaaS (software as a service) metrics.
3. Managing AR/AP, meaning accounts receivable and accounts payable.
4. Creating journal entries.

## Access and approval

The connection is not limited to reading. Claude receives both read and write access, which lets it take action directly in the books. The listing pairs that access with a review step: any entry that Claude creates can route through Rillet, where the user approves it before it posts, with a full audit trail. The listing's word is "can," so it presents approval routing as something available for the entries Claude creates.

## Freshness of the data

On the question of how current the numbers are, the listing says that Rillet "runs on live data, not synced snapshots." The stated result is a real-time view of the books for the user.